Picture an organization that builds with the Claude API and has grown to many developers, several workspaces and a long list of Developer API keys, the keys used to call Claude. Managing those three things by hand happens in the Claude Console. Managing them from a program happens through the Admin API, which covers the members, workspaces and Developer API keys of a Claude Console organization once the program holds an admin credential.